`/claude-api prompt-audit`, run in Claude Code, may narrow an outdated verification rule without removing it. This proposed edit comes from a support-desk example targeting Claude Opus 5:

```text
-After any refund or escalation, verify twice before submitting: re-fetch
-the order, re-check every figure in your reply against the fresh lookup,
-and review the reply a second time for errors.
+Before submitting a refund or an escalation, re-fetch the order and confirm
+every figure in your reply matches the fresh lookup.
```

The order lookup and figure check remain, and the second review of the reply is dropped.